**Escaping quotes in invalid tool input**

Broken tool input can contain quotes and other special characters, as in a fragment such as `{"city": "Par`. Pasting that text between hand-written braces and quotation marks does not escape them. A JSON library does the escaping correctly, so it is the right way to package input that Claude's fine-grained tool streaming delivered in unparseable form. This Python snippet shows a serializer producing the `INVALID_JSON` wrapper that goes into an error `tool_result` in the Claude Messages API:

```python
import json

raw_input = '{"city": "Par'
print(json.dumps({"INVALID_JSON": raw_input}))
```